**Don't cache the assertion at startup**

A geology field-notes service loads all of its secrets into memory when the process boots and then runs for weeks. A developer adding customer-paid Claude usage is about to treat the token for `auth.claude.com` the same way.

That token needs different handling. In Linked billing, in beta on the Claude API, requests to `auth.claude.com` use a client assertion: a JWT from the developer's identity provider, issued for the OAuth app's **Expected audience**. It lives in the file that the `CLIENT_ASSERTION_FILE` variable names, and the JWT in that file rotates. A copy taken at boot would miss each replacement. Anthropic's samples that use `CLIENT_ASSERTION_FILE` open the file again on every request for this reason. The service should do likewise, reading the file just before each call to `auth.claude.com`.